`startupTimeoutSec` is an integer setting on a `stdio` (local command) entry of `managedMcpServers`, the key that lists managed MCP servers in Claude Desktop on 3P. It is the maximum wait, in seconds, for the local server to start and list its tools. The default is 120.

```json
{
  "name": "tickets",
  "transport": "stdio",
  "command": "/usr/local/bin/tickets-mcp",
  "startupTimeoutSec": 240
}
```